**The setup step "Check the scan of the version you want served"**

**Check the scan of the version you want served** is the Plugins API release pipeline step to repeat when a content scan blocks a version during setup and you want to look again. If the scan is `processing`, you are also free to move to a different version, provided you do not do it by uploading the same files. Take care with uploads at this stage: a plugin that is not pinned yet can be lost to members after an upload.